**What can vary by operating system in an MCP server entry**

In Claude Desktop on 3P, the kind of `managedMcpServers` entry decides which values may differ across Windows, macOS and Linux. For remote servers and the web search connector, these are the header script and its arguments: `headersHelper` and `headersHelperArgs`. For a server run as a local command over `stdio`, they are `command`, `args`, `env`, `envHelper` and `envHelperArgs`. All such variants live in `platformOverrides`. A per-system `headersHelper` belongs there only when the base entry already defines a `headersHelper` of its own.